Kenji is tightening validation on his team's LLM gateway and plans to refuse any request whose user metadata has keys he hasn't seen before. One unfamiliar key turns up in Claude Code traffic, inside the JSON string in `metadata.user_id`:

```
"fallback_check":1
```

He should allow it. Claude Code adds this key to some of its own classifier requests, the requests that check an action in auto mode, when auto mode's server-side checks don't reach a session.

Refusing these requests has a visible cost for developers. After some rejections, Claude Code denies the action that the request was checking. Kenji's validation rule therefore needs to accept requests that carry `fallback_check` in `metadata.user_id`.